An automated dependency bot opens a one-line change on a school's essay-feedback tool: the Anthropic Python SDK goes from 0.x to 1.x. The teacher who maintains the tool usually merges such bumps without reading them.

This one needs a closer look. Moving the Anthropic Python SDK from 0.x to 1.x is a major-version upgrade. It involves breaking changes, meaning that code written for 0.x may need edits, and it sets a new minimum Python version, which the school's server has to meet.

Before merging, she opens the upgrade guide at `https://github.com/anthropics/anthropic-sdk-python/blob/main/MIGRATION.md`. She compares the minimum Python version stated there with the one on the server, then checks the tool's code against each breaking change using the guide's before/after code. The guide also supplies the upgrade command.